"Working with the API" is the section that follows the course introduction in Claude with Amazon Bedrock, a course on Claude Academy. It has eight lessons, in this order: Accessing the API, Making a request, Multi-Turn conversations, System prompts, Temperature, Streaming, Controlling model output and Structured data. A quiz on working with the API comes after the last lesson.